**Keeping a slow hook from looking like a hang**

A host application such as Claude Desktop could end a turn as hung while a Claude Code hook was taking a long time. The November 12, 2026 release addressed this for SDK sessions and for `claude -p` runs, with the fix applying once the host includes Claude Code 2.1.323. The mechanism was a progress heartbeat, emitted at 30-second intervals for as long as the hooks run long.